**Where each part of a new plugin eval case goes**

When you start a new eval suite for a Claude Code plugin, the request text goes in the body of `prompt.md`, with case fields in that file's frontmatter. A rubric or pattern goes in the body of a Markdown file under `graders/`, whose frontmatter carries the grader's type and options. Only `context.*` fields call for a `case.yaml`, so that file can be left out. These pieces share one case directory under `evals/`, and together they form the layout that `claude plugin eval init` generates.